**Porting note: taking an agent with memory from the Claude API to Amazon Bedrock in Terraform**

A team defines a Claude Managed Agents agent and its memory with the beta `anthropics/anthropic` Terraform provider, and now wants the same thing on Amazon Bedrock. The work involves more than a new provider block, because the provider files its resource types under three kinds: Managed Agents, Managed Agents on Amazon Bedrock, and Organization. A Bedrock configuration uses only the second kind.

Three types have a Bedrock counterpart:

| Object | Managed Agents | Managed Agents on Amazon Bedrock |
| --- | --- | --- |
| Agent | `anthropic_beta_agent` | `anthropic_beta_bedrock_agent` |
| Memory store | `anthropic_beta_memory_store` | `anthropic_beta_bedrock_memory_store` |
| Memory | `anthropic_beta_memory` | `anthropic_beta_bedrock_memory` |

The remaining Managed Agents types belong to the first kind and stay out of the Bedrock configuration. They are `anthropic_beta_environment` for environments, `anthropic_beta_vault` and `anthropic_beta_vault_credential` for vaults and the credentials in them, `anthropic_beta_deployment` for deployments, and `anthropic_skill` for skills. Sessions are not something to port, since Terraform doesn't create them: the application starts a session, or a deployment does on its schedule.

For Bedrock, the provider block sets `platform = "bedrock"`, `aws_region` and `aws_account_id`, and omits `organization_id`. Unset `AWS_BEARER_TOKEN_BEDROCK` before running, or the provider stops, and run Terraform as an IAM role rather than an IAM user.

The names above are not a complete catalog. The Terraform Registry lists the other resource types and the data sources, and each resource's Registry page is where its arguments come from. Expect breaking changes while the provider is in beta.